A network engineer maintains a gateway between Claude Desktop and the company's model provider. The gateway rejects beta values it doesn't recognize, so he wrote a small filter that strips one of them out.

The managed setting `toolSearchEnabled`, which controls tool search, can replace that filter. Claude Desktop v19.28495.1 (2026-12-15, also covering 19.28495.0) changed it so that `false` also leaves out the beta value `per-turn-control-2026-07-01`, the one that his filter removes.

He sets `toolSearchEnabled` to `false` explicitly and confirms that devices run that release or later. Unset is a different case: since v19.56994.1 (2026-12-22), an unset value turns on tool search and Claude Code's other experimental betas where the base URL of Amazon Bedrock or Vertex AI is Amazon's or Google's own host.